# Troubleshooting: A Prompt Leaves Claude Guessing

**Symptom.** A prompt sent through the Claude API gives weak results or scores poorly in an evaluation, and its first line is a loose, conversational question.

**Likely cause.** The opening makes Claude work out what is wanted. Anthropic's "Building with the Claude API" course on Claude Academy teaches that Claude responds best when treated as a capable assistant who needs clear direction, and not as someone expected to guess.

**Diagnosis.** Read the first line alone and test it for the two principles it should follow, clarity and directness. If the wording is not simple, or if it leaves room for ambiguity about the job Claude should do, it needs a rewrite.

**Fix.** Start with a direct action verb and be specific about the task. Two before-and-after pairs from the course show the pattern.

A question about geothermal energy:

```text
Before: I was reading about renewable energy and geothermal energy sounds neat. What countries use it?
After:  Identify three countries that use geothermal energy. Include generation stats for each.
```

A question about diet:

```text
Before: What should this person eat?
After:  Generate a one-day meal plan for an athlete that meets their dietary restrictions.
```

In each pair the stronger version is an instruction that spells out what the answer should contain.

**Verification.** If the prompt has an evaluation, run it again after the edit and compare scores. In the course's meal plan example, the score stood at 2.32 with the question and reached 3.92 with the instruction, an improvement that came from restructuring only the opening line. Those figures belong to that example alone.